**I'm new to this. If I give Claude my buyout template along with Anthropic's lbo-model skill, does it start typing formulas straight away? I'd like a chance to explain a few things first.**

You get that chance. Anthropic's lbo-model skill, from the financial-services repository, instructs Claude to clarify requirements before it fills in any formula in a leveraged buyout (LBO) template. Claude is told to examine the template's structure first: its sections, which columns stand for which periods, and any formulas already present. If the structure, the calculation methods or the requirements are ambiguous, it should ask you before proceeding. It should also confirm key assumptions, meaning important inputs, calculation preferences and specific requirements. Formula work begins only after the template is understood.